AI Fluency for Scientists (beta), a Claude Academy course, includes an exercise for finding the benchmark (a standard test for AI models) most relevant to a learner's research. Learners go to their course chat and ask Claude:

```
Which public AI benchmark is closest to my work? Give me the link. Tell me what it tests, describe one task without copying it, and list the parts of my work that it does not test.
```